# Troubleshooting: `is not in your role's availableModels allowlist` on Claude apps gateway

**Setting.** Claude apps gateway runs on AWS with Amazon Bedrock upstream, and each team has its own model id tied to a Bedrock application inference profile: `platform-claude-opus-4-8` and `data-claude-opus-4-8`. Policies under `managed.policies` in `gateway.yaml` pin each identity provider (IdP) group to its team's id, with `team-platform` listed before `team-data`.

**Symptom.** A developer who belongs to both teams runs `claude --model data-claude-opus-4-8`, and the session fails with `is not in your role's availableModels allowlist`. The message can mislead, because the model it names is Claude Code's default model rather than the id the developer typed.

**Cause.** Being in two groups doesn't combine their allowlists. By default the gateway stops at the first matching policy, so someone whose only groups are `team-platform` and `team-data` receives the `team-platform` policy, which doesn't include the data team's id.

**Fix.**

1. Create an IdP group for the combination, such as `team-platform-and-data`, and add the developer to it.
2. Add a policy for that group ahead of the single-team entries, allowing both ids and carrying over any other settings from the two team policies:

```yaml
    - match: {groups: [team-platform-and-data]}
      cli: {availableModels: [platform-claude-opus-4-8, data-claude-opus-4-8], enforceAvailableModels: true}
```

**If the error persists,** check two things:

- **Stale membership.** The gateway doesn't see a new group for a signed-in developer until they run `/login` again or the next silent refresh happens.
- **Order.** If the pair's policy sits below `team-platform`, the platform policy still matches first for a developer who is in that group.